**Q: Is there any way for my server to know who opened my Zoom App before I've run them through OAuth?**

Yes, by reading an HTTP header. When Zoom loads a Zoom App's frontend, it sends a header named `X-Zoom-App-Context`. The Zoom Apps architecture reference in the partner-built Zoom plugin (Anthropic's knowledge-work-plugins repository) describes this header as encrypted and says it contains user and meeting context, which allows your backend to identify the user without OAuth. Because the value is encrypted, the backend has to decrypt it first, and the reference's Node.js sample does that with the app's client secret.